# Troubleshooting: Claude Code behaves differently on a managed machine

When an organization deploys managed settings, several surprises trace back to specific keys. The entries below assume this configuration:

```json
{
  "forceLoginMethod": "claudeai",
  "forceLoginOrgUUID": ["xxxxxxxx-xxxx-xxxx-xxxx-xxxxxxxxxxxx"],
  "availableModels": ["opus", "sonnet"],
  "enforceAvailableModels": true,
  "allowedMcpServers": [{ "serverUrl": "https://api.githubcopilot.com/*" }],
  "allowManagedMcpServersOnly": true,
  "sandbox": { "enabled": true, "failIfUnavailable": true },
  "requiredMinimumVersion": "2.1.285",
  "cleanupPeriodDays": 7,
  "companyAnnouncements": ["Welcome to Acme Corp! Review our code guidelines at docs.example.com"]
}
```

**Claude Code won't start.** Two keys can cause this. `requiredMinimumVersion` refuses any version older than 2.1.285. `failIfUnavailable` stops startup when the sandbox fails its startup check, though not in an Anthropic-hosted environment.

**My login isn't accepted.** `forceLoginMethod` and `forceLoginOrgUUID` pin the method and the organization, so only a claude.ai login in the listed organization works.

**A model I want isn't usable.** Sessions are limited to Opus and Sonnet models. Choosing Default is no way around it, because `enforceAvailableModels` makes that option follow the list.

**My MCP server doesn't load.** Only the GitHub MCP server is allowed, and it is identified by URL, so naming another server "github" changes nothing. Stdio servers never load while the list contains only URL entries. An allowlist of your own has no effect either, since `allowManagedMcpServersOnly` leaves the managed list as the only one in force.

**An older transcript is gone.** `cleanupPeriodDays` removes session transcripts and some other local data after 7 days.

**A message appears at launch.** It comes from `companyAnnouncements`, an array of strings, and every user sees it at startup.